# Lab exercise: inspect a message thread, then hand it to the tool runner

This exercise uses the SDK helper for message threads, a beta Claude Messages API feature that continues a server-held conversation from the previous response `id`. Begin with a helper named `thread` that has tools and one completed turn. Python names come first.

**1. Read the state.**

| SDK | Full conversation | `id` the next turn continues from |
| --- | --- | --- |
| Python, Ruby | `thread.messages` | `thread.previous_message_id` |
| TypeScript | `thread.messages` | `thread.previousMessageId` |
| C# | `thread.Messages` | `thread.PreviousMessageID` |
| Go | `thread.Messages()` | `thread.PreviousMessageID()` |
| Java | `thread.messages()` | `thread.previousMessageId()` |
| PHP | `$thread->messages()` | `$thread->previousMessageId()` |

**2. Stage a message.** Call `thread.append(...)` (C#, Go: `thread.Append(...)`; PHP: `$thread->append(...)`). The message is added, but no request leaves the process. Calling `thread.fork()` to keep a copy is equally silent.

**3. Attach the beta tool runner to this thread.** Use `thread.tool_runner()`. The other spellings are `thread.toolRunner()` in TypeScript and Java, `thread.ToolRunner(tools)` in C#, `thread.NewToolRunner(tools)` in Go, `$thread->toolRunner()` in PHP and `thread.tool_runner` in Ruby.

**4. Compare with a threadless runner.** A tool runner created separately still uses a thread by default, so turn that off when creating it:

- Python: `tool_runner(..., thread=False)`
- TypeScript: `toolRunner({ ..., thread: false })`
- C#: `ToolRunner(parameters, tools, thread: false)`
- Go: `BetaToolRunnerParams{DisableThread: true}`
- Java: `ToolRunnerCreateParams.builder().thread(false)`
- PHP: `toolRunner(..., thread: false)`
- Ruby: `tool_runner(..., thread: false)`

**Question.** Which steps give the tool loop your existing conversation? Only step 3 does, because that runner operates on the helper that you already hold.